**My understanding is that the Anthropic Ruby SDK only gives you assembled content once the whole message is done. Can't I get each block as it finishes?**

You can get blocks one at a time. While you iterate over the `MessageStream` from `client.messages.stream`, the SDK yields `Anthropic::Streaming::ContentBlockStopEvent` when a full `ContentBlock` object has been accumulated. The block is available as `event.content_block`:

```ruby
stream.each do |event|
  case event
  when Anthropic::Streaming::ContentBlockStopEvent
    puts("content block finished accumulating #{event.content_block}")
  end
end
```

One exception applies in beta. In `client.beta.messages.stream`, with `resumption` enabled and the `resumption-2026-10-08` beta, a response can stop in the middle of a block. The event for that cut-off block has `event.incomplete` set to `true`, and `event.content_block` is then an `incomplete_*` block.